**Q: Sketching the logic that runs right after each Claude Messages API call. What should it branch on first?**

Branch on `stop_reason`, the field that tells you why Claude stopped generating. Its value decides among four courses of action:

- **Use the output as it is**, as with `end_turn`, where Claude finished naturally. With async tools, a call may still be running at that point, and its result needs sending when ready.
- **Continue the conversation**, as with `tool_use` (run the tool and return the result) or `pause_turn` (send the assistant content back).
- **Retry the request**, for example with a higher limit after `max_tokens`.
- **Fall back to another model**, as with `refusal`.

Requests that enable Resumable Messages (beta) follow that feature's own steps for `max_tokens`, `tool_use`, `pause_turn`, `refusal` and `model_context_window_exceeded`.